A museum network keeps Claude's Slack setup in Git and wants the channels to match it. With the Claude Tag API (beta, Claude Enterprise organizations only), the developer keys the configuration by Slack's own IDs and finds each channel by them, shown here in Python:

```python
client = anthropic.Anthropic()

page = client.beta.organization.claude_tag.slack_channels.list(
    slack_workspace_id="T01ABCD2EFG",
    slack_channel_id="C05HJKL6MNP",
)
```

Any missing channel gets set up. The job compares each returned channel's stored values with the configuration, sends the settings that differ, and clears undeclared ones with `null`.

Two exceptions apply. The reply mode can't be cleared, so it is omitted unless declared. If the environment is refused with `runner_pool_restricted`, the job resends the other settings and reports the difference to an organization owner. A sync can end running sessions or let Claude answer where it didn't before.